To personalize Anthropic's plugin that recreates Claude Code's deprecated Explanatory output style, a user makes a local copy, and the suggested shortcut is asking Claude to read https://docs.claude.com/en/docs/claude-code/plugins.md and do the setup. Someone who wants it off but still on the device disables it, while someone who wants the code removed uninstalls it. These three options, called update, disable and uninstall, come from the README of the Explanatory Output Style plugin.